Priya Raman is starting a Zoom app for her company's support desk. She needs to know which permission each API call requires, and she doesn't want to read Zoom's whole documentation tree first.

The Zoom plugin for Claude has a lookup file for this. The plugin lives at `partner-built/zoom-plugin` in Anthropic's knowledge-work-plugins GitHub repository, and its OAuth skill includes `skills/oauth/references/granular-scopes.md`. That file maps Zoom API endpoints to granular OAuth scopes, the permission strings an app needs for each call. It cites developers.zoom.us/docs/integrations/oauth-scopes-granular/ as its origin.

The file is organized by product, including Contact Center, Docs and Marketplace, with tables that pair an endpoint with its scopes. Priya finds the product, then the row. "List teams" under Contact Center, for example, shows `contact_center:read:team:admin`. The plugin's `/setup-zoom-oauth` workflow helps choose the auth model, scopes and redirect flow.